**Q: How many questions per turn in the ai-governance-legal cold-start interview?**

The limit is 2-3, and subparts count. The cold-start-interview skill, which handles setup for the ai-governance-legal plugin in Anthropic's claude-for-legal repository, defines the limit as 2-3 answerable prompts per turn. One question with 5 subparts therefore counts as 5 questions and exceeds it. The skill gives Claude a practical test: can the user answer without scrolling? If the questions don't fit on one screen, there are too many. Where possible, the skill prefers structured tap-through questions, because those require neither scrolling nor typing.